An email signed "Anthropic onboarding" reaches the engineer behind a library's Claude-based book-recommendation kiosk. It offers an account address to add to the library's Google Cloud encryption key.

She should not use it. When setting up customer-managed encryption keys (CMEK) for Claude with Google Cloud KMS, exactly one address is granted access on Anthropic's behalf, and an address that arrives by email or chat is never to be used:

```text
anthropic-cmek-client-us@gcp-anthropic-cmek-clients.iam.gserviceaccount.com
```

In the Google Cloud console, this address goes into **New principals** in the Grant access dialog. With gcloud, the `--member` flag of `gcloud kms keys add-iam-policy-binding` needs the prefix `serviceAccount:` in front of it:

```bash
--member="serviceAccount:anthropic-cmek-client-us@gcp-anthropic-cmek-clients.iam.gserviceaccount.com"
```

She compares the value in her command against this address character by character and deletes the email.